**Q: Is the mount location required when attaching a GitHub repo to a Managed Agents session? Where does it end up if I skip it?**

You can omit it. On a `github_repository` session resource in Claude Managed Agents (beta), `mount_path` sets where the repository appears in the sandbox, and it is optional. Without it, the location is `/workspace/<repo-name>`, so `https://github.com/org/repo` lands at `/workspace/repo`. The field's spelling depends on the SDK: Python uses `mount_path`, Java and PHP use `mountPath`, and C# and Go use `MountPath`. Set it only when you want a location other than that default.